**New to Merkle trees. In plain terms, when does an event from the Activity Feed count as verified against the Access Transparency log?**

In the transparency log (beta), each event is stored as a leaf. Rebuild the candidate leaf or leaves for the new event, hash each one, and fetch its inclusion proof. The proof's audit path leads from the event's index up to the tree's root. Walk it from each leaf hash. If any walk reproduces the checkpoint's root hash, the event verifies. If none does, you were served something other than what the log committed.

Watch the checkpoint inside the proof response, because it can differ from yours. Check its origin line and signatures, and link it to your history with a consistency proof, before verifying anything against it.